A script that needs a count of passed and failed security controls for three linked organizations has to make three requests and do the counting itself. Claude Platform's Compliance API offers no summary route and no per-control route for this data, and a call cannot span organizations. The script needs no paging loop, because the results for an organization are not split into pages. These are the rules of the Security posture results endpoint, `GET /v1/compliance/organizations/{organization_id}/security_posture`.